**Verdict table: same, different or refused on Claude API version `2026-10-21`?**

Each row describes a request that worked on `2023-06-01` and what happens when it is sent on `2026-10-21`.

| Request | Verdict |
| --- | --- |
| Claude 4.7 or later, no sampling parameters sent | Same. These models accept only the default sampling values already. |
| Claude Sonnet 4.6, never sent `temperature`, `top_p` or `top_k` | Same. Defaults apply, including `temperature` 1.0, as on a `2023-06-01` request that omits them. |
| Claude Sonnet 4.6, lowered `temperature` now deleted | Different. The more consistent output is lost and no setting replaces it. |
| `document` block directly in an `assistant` message | Refused, 400. Send it in a `user` message. |
| Document inside a web fetch tool result Claude returned | Accepted, because it is nested. |
| Non-empty `citations` on a `user` `text` block, also within `search_result` | Refused, 400. Remove them. |
| `citations` on an `assistant` `text` block | Accepted. |
| `"citations": {"enabled": true}` on a document or search result | Accepted. |

The third row is the one that produces no error, so only a look at the output reveals it. A team that relies on a non-default value has two options: stop sending the parameter, or keep that request on `2023-06-01`.

The breaking changes behind these verdicts reach beyond live calls to `POST /v1/messages`. Token counting is subject to them, and so is every individual request inside a Message Batch created with `2026-10-21`.